**`./data` mounts and ownership in the tunnel compose file**

`./data` is mounted into two services of the programmatic-access compose file for MCP tunnels on Claude Platform (research preview). `setup` gets `./data:/data`, which is writable. `mcp-proxy` gets read-only mounts of both the data and its config file:

```yaml
volumes:
  - ./config/mcp-proxy.yaml:/etc/mcp-gateway/config.yaml:ro
  - ./data:/data:ro
```

The containers run as the non-root UID `65532` and need write access to `data/`, so the directory is handed to that user:

```bash
sudo chown 65532:65532 data
```